A platform team at a payroll software company routes all outbound API traffic through a caching proxy shared by several internal services. One engineer wants to send the audit job's log reads through it too, to save repeated downloads.

That job reads the Access Transparency transparency log, a beta feature of the Claude Platform Compliance API served under `https://api.anthropic.com/v1/compliance/transparency_log/`. The log is an append-only, signed record of an organization's Access Transparency events. A shared proxy is the wrong place to cache it. Responses from these endpoints are cacheable only by the client that requested them: every response has `private` in `Cache-Control`, and responses carry `Vary: x-api-key`. A shared cache must not sit in front of these endpoints.

The engineer takes the audit job off the shared caching path and keeps any caching inside the job itself.